**Spend tables in the Claude apps gateway**

The Claude apps gateway keeps six spend-related tables: `spend`, `spend_limits`, `admin_audit`, `principal_emails`, `principal_groups` and `pooled_spend`. They hold spend counters, configured caps and pooled budgets, the trail of limit changes, two kinds of identity data, and group spend against pooled budgets. An hourly sweep enforces the retention windows. The `spend_limits` table is the exception to aging out, as its rows stay until deleted via the API. `principal_groups` exists from gateway v2.1.317 and `pooled_spend` from gateway v2.1.316.